**`first_prompt`, `git_branch`, `cwd` and `tag` on `SDKSessionInfo`**

`first_prompt`, `git_branch`, `cwd` and `tag` are four `str | None` properties of `SDKSessionInfo`, the session metadata type in the Python Agent SDK. `first_prompt` holds the first meaningful user prompt in the session. `git_branch` holds the Git branch at the end of the session. `cwd` holds the session's working directory. `tag` holds the user-set session tag, which the `tag_session()` function assigns.

```python
from claude_agent_sdk import list_sessions

for session in list_sessions(directory="/path/to/project"):
    print(session.first_prompt, session.git_branch, session.cwd, session.tag)
```